**PHP `$thread->send` and Ruby `thread.send_message`**

`$thread->send([...])` in PHP and `thread.send_message({...})` in Ruby each send one turn through the SDK's message thread helper. The helper manages a message thread, a beta Claude Messages API feature that stores a conversation on the server briefly so later requests carry only new messages. Both SDKs create the helper with a method named `thread` on the beta messages resource. The minimum releases are PHP 1.2.0 and Ruby 2.2.0.

```php
$thread = $client->beta->messages->thread(...);
$thread->send([...]);
```

```ruby
thread = client.beta.messages.thread(...)
thread.send_message({...})
```